**destroy = false or prevent_destroy = true: which one do I need?**

*I keep confusing two lifecycle settings. I have one Anthropic resource to drop from Terraform without losing it, and another that must survive any bad plan. Which goes where?*

They serve different purposes with the Anthropic Terraform provider.

For the resource you want to stop managing, write a `removed` block that contains `lifecycle { destroy = false }`. Terraform stops managing the resource, and it isn't archived.

For the resource that stays in your configuration but needs a guard, add this to it:

```hcl
lifecycle { prevent_destroy = true }
```

Use that setting on anything that a mistaken plan must never archive.